**I honestly can't tell if my Claude Code plugin's hook is running at all. It shows no errors and I see no effect. How can I prove it one way or the other?**

Watch it run in the debug log. Turn on debug logging first, then trigger the hook's event on purpose. For a `PostToolUse` hook, asking Claude to edit a file is the way to do that. Afterward, open the debug log: a hook that ran shows up there along with its exit code.

Do this after confirming that the event name matches exactly, including case, and that the `matcher` for a tool event matches the tool name.